Before pulling a batch of Claude-made files onto a small server, a systems administrator wants to sort them by date, skip certain file types and estimate the disk space needed.

The Claude Compliance API gives him these details without a download. `GET /v1/compliance/apps/chats/generated-files/{claude_gen_file_id}` returns metadata for a file the assistant created via tool use, including three useful fields. `created_at` is the creation timestamp in date-time format, such as `2019-12-27T18:11:19.117Z`. `mime_type` is the MIME type of the stored file. `size_bytes` is a number giving the stored file's size in bytes.

Each of the three is given only when available and can be null. His sorting and totals need a rule for missing values, because a null size means the size is unavailable, which isn't the same as zero.